"List the CAs in use" is the first step when checking a Claude Enterprise MCP tunnel during a compromise response. The engineer prints the fingerprint of the certificate authority (CA) for each install of the tunnel. Stopped installs are included, and so are installs that share a cluster or host. For a Helm install, the engineer uses that install's own name and cluster context. For a Docker Compose install, the engineer uses its own deployment directory.